# Worked example: styling a morning production report in Claude for Manufacturing

Suppose a user of the Claude for Manufacturing plugin asks for the morning production report and plans to take it into a meeting. The plugin's style guide, `shared/artifact-style.md`, settles several choices.

**Does it deserve a page?** It does. The guide calls for an HTML page, or artifact, when the output will be referred back to, printed, taken into a meeting or handed on, and it lists the morning production report as an example. Had the user asked for a single number, the chat reply alone would have been the deliverable.

**Title and prose.** The page title and section headers use the display font at weight 600, and nothing else does. Any explanatory text read as prose uses the body font.

**The table.** Imagine columns for work order number, part number, quantity, minutes and date. Every one is set in mono, as counts and currency would be, and paired with tabular figures:

```css
font-family: var(--font-mono);
font-variant-numeric: tabular-nums;
```

Work order and part numbers get mono because they are identifiers, not prose. The guide's illustration is the pair `PN-4471-B` and `PN-4471-8`, which a reader must be able to distinguish at a glance.

**Status colors.** Where a row needs a status, the skill draws on the semantic tokens, shown with their light-mode values:

```css
--good: #2E7248;
--good-soft: #E3EFE7;
--warn: #A8641A;
--warn-soft: #F7EBDA;
--critical: #A93226;
--critical-soft: #F9E9E7;
```

Each main color has a `-soft` tint beside it. The guide forbids reusing these colors as branding, so they are not borrowed to decorate the report.